Demanding reasoning and long-horizon agentic work are the territory of a Claude model whose adaptive thinking never turns off. Developers steer its thinking depth, latency and cost mainly with effort, the token-spending parameter, choosing among five levels: `low`, `medium`, `high`, `xhigh` and `max`. An API request that names no level gets `high`. That model is Claude Fable 5.2, and Claude Mythos 5.2 follows the same effort recommendations.